A Pro, Max, or Ultra subscriber who wants only a few chosen people to open a Claude artifact does that by sending email invitations, which are available in beta. The broader setting on these plans has just two positions: keep the artifact to yourself with "Only you," or open it up with "Anyone with the link." Both positions are found under "Who has access" after you click "Share" on the artifact.